**Wiring up a "check again" button**

Commuters using a ferry-status chatbot can press a button that means "look at the page again, right now." The developer needs the request behind that button to avoid any stored copy of the page. With Claude's web fetch tool in the Messages API, that takes one field in the tool definition:

```json
{
  "tools": [
    {
      "type": "web_fetch_20260309",
      "name": "web_fetch",
      "use_cache": false
    }
  ]
}
```

The `type` matters, because `use_cache` requires `web_fetch_20260309` or a later version such as `web_fetch_20260318`. On Microsoft Foundry, Azure-hosted deployments offer only `web_fetch_20250910`, so the setting is unavailable there. Left out, `use_cache` is `true` and cached content may be returned. Bypassing the cache adds latency, so the developer sends this definition when the button is pressed and omits the field for ordinary questions.